Samuel inherited a customer-support bot built on the Claude API. Its system prompt and tool descriptions were tuned long ago for earlier Claude models, and he has been rereading them line by line, guessing which instructions are leftovers.

Claude Code has a tool for this job in its `claude-api` skill. Version 2.1.221 (August 4, 2026) added a `prompt-audit` subcommand to that skill. It audits prompts and tool descriptions for patterns written for older models.

Both kinds of text are in scope, which matters to Samuel because the bot's dated wording sits in its tool descriptions as much as in the main prompt. He checks `claude --version` for 2.1.221 or later, then uses the `claude-api` skill's `prompt-audit` subcommand on the bot's code.